A long-idle chat or task gets a fresh period before automatic deletion when it stops belonging to a project in Claude Desktop on third-party (3P). Two user actions have this result: deleting the project, and moving the chat or task out of it. In both cases the app begins a new retention period, which is the length set in `chatSessionRetentionDays` for a chat or in `taskSessionRetentionDays` for a task.